A high school computer science teacher wants to show her class something Claude has actually made, together with how people got it to do so. A finished screenshot would not teach much without the steps behind it.

The `demos` directory of Anthropic's GitHub repository anthropics/claude-code-playground fits that goal. It holds what the Anthropic DevRel team calls "art-of-the-possible" demos. Each one presents the result plus the story of how it was made, because the point is to show what Claude did and how the DevRel team prompted it.

She should present the material with its caveats. The repository is not an official Anthropic product, its entries are provided as-is with no support and no guarantee they still work, and the team describes its contents as "here is what we did", not "here is what you should do".